Gap-surfacer, the gap-tracking skill in Anthropic's claude-for-legal regulatory-legal plugin, adds an extra warning to its Slack confirmation step whenever a message contains citations, deadlines or compliance conclusions. In that case the skill tells Claude to say to the user: "⚠️ The citations in this message are unverified — I'm not confirming they're current before sending. Do you want me to add a 'verify before acting' line?" The warning comes before the message is sent.